Test coverage is the goal for a QA engineer at a solar installer, who is writing mock responses for a wrapper around Claude's Compliance API. She wants to know which delete calls need a test for "blocked by the organization's own settings, even though the key has the right permission".

There are two such calls:

```text
DELETE /v1/compliance/apps/projects/{project_id}
DELETE /v1/compliance/apps/chats/files/{claude_file_id}
```

The first can be refused when the project is in the new projects experience, and the second when the file belongs to such a project. The refusal is a 403 `permission_error` in which an organization's compliance settings, not the key's scopes, blocked the delete. Her mocks should set `error.details.error_code` to `organization_requires_own_api_key` in one case and `organization_compliance_restricted` in another. The two calls word their messages differently, so assertions belong on the code.